`data` and `next_page` are the two fields that the List Project Tag Values endpoint of the Claude Admin API returns. `data` is an array of `BetaProjectTagValue` objects, the listed values on the current page, ordered by their lower-case form. `next_page` is an opaque cursor string for the following page, to be passed as the `page` query parameter, or `null` when there are no more results. The endpoint is in beta for eligible Claude Enterprise organizations.